A tier alias like `opus` in Claude Desktop on 3P uses the model that has been tagged as standing in for that Claude tier. The possible tags are `sonnet`, `opus`, `haiku`, `fable` and `mythos`. Should more than one model carry the same tag, the alias goes to the earliest in the list unless one is marked as the default. Within an `inferenceModels` entry, the tag is `anthropicFamilyTier` and the mark is `isFamilyDefault`.

```json
{"name": "claude-sonnet-5", "anthropicFamilyTier": "sonnet", "isFamilyDefault": true}
```